To have Claude Cowork read an account's files and save the finished health summary next to them, gather those files in one location on your computer first. A usage export, the customer's success plan and the most recent NPS responses are typical contents. Then direct Cowork to that location, which serves as both its source and its destination. In Cowork this is called setting the working folder.